**Surely the Claude API returns an error whenever earlier thinking gets discarded?**

It doesn't always. On models with preserved thinking, such as `claude-sonnet-5-5`, earlier reasoning can be lost silently in five ways:

1. Setting `prefix_mismatch_behavior` to `"drop_block"`, which discards invalid thinking blocks.
2. A batch item.
3. A model switch.
4. A move to another account.
5. Code that sends no thinking back.

When you send the `thinking-binding-controls-2026-08-01` beta header, the first four each leave an entry; dropped blocks, for instance, appear in the response's `input_transformations` array. The fifth leaves no entry even with the header. To catch it, inspect your outgoing requests and confirm that they contain `thinking` blocks.